Gusto and QuickBooks Payroll are the payroll connectors of the `month-end-prep` skill in Anthropic's small-business plugin. They report payroll actually run: gross pay, employer taxes, net pay and contractor payments, each as a month total. Step 5a of the skill's workflow uses those figures to reconcile the ledger's payroll expense against what was paid rather than what was planned. The skill limits the data to totals and states that no per-person data enters the close packet, the set of files exported at the end of the close.